**Inherited a codebase that calls the Claude API, with no billing access and no logs. My lead still wants numbers on potential savings. What can I honestly give?**

An ordering, without specific figures. A profile built from a pure code read, with no usage reports, no `usage` logs and no bill total, supports only relative buckets ("largest / medium / small") or an order-of-magnitude band for each lever's savings ceiling. You might mark caching the stable prefix as largest and trimming unused tool schemas as small, if the code points that way. Percentages or dollars would make an estimate look like a measurement. To earn firmer units, get the bill total or start logging `response.usage` per request; either one lets you quote ceilings as a percentage of the current bill.